Product descriptions for an online furniture shop are translated by several subagents under one coordinating agent on Claude Managed Agents. The developer asked for incremental text on the session stream, and it works for the coordinator. For other turns, whole messages show up with no `event_start` or `event_delta` before them.

That symptom has two causes. Either this connection didn't opt in with `event_deltas[]`, or the turn ran on a different thread. A connection previews only the thread it is reading, and the session-level stream's previews cover the primary thread alone. Since the opt-in is present here, find the thread that ran:

```
GET /v1/sessions/{sid}/threads
```

Then open that thread's own stream with the opt-in, and give it a separate accumulator:

```
GET /v1/sessions/{sid}/threads/{tid}/stream?event_deltas%5B%5D=agent.message
```

Thread endpoints need the managed-agents beta header.